Walking into a meeting prepared means knowing what the event covers, what was said with the attendees over email and in Slack threads, and what the relevant documents contain. Claude can draw on the user's own copies of those materials and post one note per meeting each morning, covering that day's calendar and whatever the user asked to know beforehand. The user gets this by setting up a meeting-prep routine, a recurring instruction given once in a direct message with Claude Tag.